The `ids[]` filter on List Files (`GET /v1/files`), in the Claude API's beta Files API, restricts the results to the file IDs that the caller supplies. Any supplied ID that does not resolve to a visible file is silently omitted from the response, and deleted files fall into that group. No error is raised for those IDs. If a request names three IDs and one belongs to a deleted file, that file is simply absent from the `data` array.